After matching supplier invoices to purchase orders for months, a bookkeeping agent on the Claude API has just moved down one model tier to save money. The developer copied over the `effort` value that was tuned on the previous model and considered the job finished.

One step remains: sweeping `effort` again on the new model. A sweep means running the same eval inputs at different `effort` settings and reading pass rate beside cost per task. Dropping a tier and lowering `effort` both trade capability directly for cost, so the developer steps one notch at a time against the eval.

A sweep covers several configurations at several trials each, and it is real API spend. Repeated trials matter, since a keep-or-revert decision should never rest on a one-case swing.